For a status report, the developer of a crossword-hint service wants a single runnable snippet that shows the version history of a Claude Managed Agents agent. She would rather not hard-code an ID into it, and the first agent in the list will do.

Two chained `ant` CLI commands cover this in the shell:

```bash
FIRST_AGENT=$(ant beta:agents list --transform id --raw-output | head -1)

ant beta:agents:versions list --agent-id "$FIRST_AGENT" --format jsonl
```

The first line lists agents as bare, unquoted IDs, one on each line, and `head -1` keeps the first result in a variable. The second line passes that value to `--agent-id`, which tells `ant beta:agents:versions list` whose versions to show, and `--format jsonl` sets the output format. If she later needs a particular agent, she can supply its ID to `--agent-id` in place of the variable.